`gpt-tokenizer`, `tiktoken` and similar libraries look like convenient shortcuts for estimating tokens in JavaScript or Python code, but none of them yields a correct number for Claude models. A tokenizer is the component that divides text into tokens, and any estimate from these tokenizers is wrong for Claude. The Claude API's `count_tokens` endpoint provides the accurate count instead, through `client.messages.count_tokens` in the Anthropic Python SDK and `client.messages.countTokens` in the Anthropic TypeScript SDK.